Pulling a new hire's details and the team org chart, and filling in the tools access list automatically according to the role, depend on a connected HRIS, a human resources information system. With that connector in place, these are the instructions Claude follows while building an onboarding plan. They come from the `/onboarding` skill, which Anthropic publishes in the `human-resources` plugin of its anthropics/knowledge-work-plugins repository on GitHub.